**Is there a plugin for Claude that can make a demo video of my web app?**

Yes. Screen Browser is a plugin listed in the Claude marketplace on claude.com, and making videos of web apps is its stated purpose. Its listing describes it this way: "Record demo, tutorial and promo videos of your web app, with AI voiceover." That covers three kinds of video: a demo, a tutorial and a promo. The voiceover on the recording comes from AI. The marketplace page for Screen Browser carries an "Add to Claude" link.